`read:compliance_org_data` is the scope that the Compliance API's effective organization settings endpoint requires. The endpoint, `GET /v1/compliance/organizations/{org_uuid}/settings`, reports the settings enforced on one linked organization, and it is called with a Compliance Access Key that carries this scope. When the key lacks `read:compliance_org_data`, the request returns 403 Forbidden.